Kwame keeps an inventory of the software on his firm's servers and wants to read the license terms for the proxy that carries Claude Code session traffic. The administrator who installed it as a service never saw any notices on screen.

Claude Code prints the license and beta notices when it downloads the self-hosted Agent Proxy. When the proxy runs as a service, they go to the log, which is where Kwame can look.

The license files are also on disk after the first download. `LICENSE.txt` and `THIRD_PARTY_NOTICES.txt` sit beside the downloaded proxy in a folder under `$XDG_DATA_HOME` of the proxy's account, not Kwame's own. That location is `~/.local/share` by default, which gives:

```
~/.local/share/claude-agent-proxy/versions/<version>/
```